"Down-left" describes a move on the grid of model tiers and effort levels used to find a cheaper configuration for a Claude-powered app; each model-and-effort pair is a cell. The move is either one effort notch lower, or one tier lower at the effort that just passed. Step 4 of the cost-reduction search tests one such cell after the prompt climb. Prompt cleanup can make a cheaper cell viable that failed before, so earlier verdicts on those cells expire when the prompt changes.